Getting overtime wrong underpays a worker, and the rules differ from state to state and with the way a business classifies its people. To handle this, Claude is told to follow whatever overtime rule the business owner has stated. If no such rule exists, the fallback is the plain weekly-overtime default, and Claude must name the rule it used. The instruction comes from the payroll-prep skill in Anthropic's small-business plugin.